**Handoff note: the ticket classifier's move from Claude Sonnet 5.5 to Claude Opus 5.6**

Priya, you're taking over this upgrade of our Messages API code, so here is what to expect from Claude Opus 5.6 and the order I'd work in.

Get an inventory before touching anything. This prompt asks Claude for a list of breakages and tells it to leave the files alone:

```text
/claude-api list what breaks moving to claude-opus-5-6. Don't edit code.
```

One item will be our thinking configuration. The classifier sets the thinking type to `between_tools`, and Claude Opus 5.6 rejects that type. Either leave `thinking` out or set its type to `"adaptive"`. Claude Opus 5.6 also has a data retention requirement, and a request can get a 400 error if it isn't met, so confirm that early.

Effort is easier to miss. We never set an effort level, so we get the model's default. For Claude Opus 5.6 that is `medium`, which is lower than the default on Claude Sonnet 5.5. Decide whether `medium` suits the classifier or whether to set a level explicitly.

Tell whoever owns the budget that both input and output prices are higher on Claude Opus 5.6 than on Claude Sonnet 5.5. The same is true against Claude Sonnet 5 and Claude Sonnet 5.6, in case the other services follow us.

Once you've read the inventory and agree with it, this prompt has Claude carry out the migration:

```text
/claude-api migrate this project to claude-opus-5-6
```